**Q: For mitochondrial percentage, I log-transform and use 5 MADs like the other single-cell QC metrics, yes?**

No. Mitochondrial percentage (MT%) is handled more strictly in the scverse QC guidelines of the single-cell-rna-qc skill, which belongs to Anthropic's bio-research plugin. The recommendation is 3 MADs (Median Absolute Deviations), applied to raw percentages with no log transformation. The tighter setting is used because high MT% strongly indicates dying cells. On top of the MAD-based detection, the guidelines add a hard threshold of 8% mitochondrial content, described as a conservative cutoff that works across most tissues. For metabolically active cell types, that threshold should be adjusted higher, to 10-15%.